Five years is how long Anthropic keeps the data tied to a submission when a user of one of its commercial products, such as Claude for Work, sends a bug report or presses the thumbs up/down button. Those two actions are examples, and the same 5-year period covers feedback provided to Anthropic generally. Anthropic's commercial retention policy calls this category feedback data.